**Q: Why is the Claude API so picky about `defer_loading` on toolsets? On my custom tools it's just a top-level flag I set however I like.**

The computer use and browser use tools (`computer_toolset_20260801`, `browser_toolset_20260801`) are client toolsets: one entry, many member tools. `defer_loading` keeps a tool out of the initial prompt until tool search loads it, and tool search treats a toolset as a single definition that loads and expands as a whole. There is no way to load part of it.

Two rules follow on the Messages API. Set `defer_loading` on each member inside `configs`, not on the entry. Give all enabled members an identical value. Breaking either rule, with an entry-level flag or with mixed values among enabled members, returns an `invalid_request_error`.